**Troubleshooting Claude Code's terminal display**

Several display problems in Claude Code share one cause: the terminal supports a capability, but Claude Code does not use it on its own. An environment variable exported before running `claude` corrects each case.

*Responses show literal `~~` markers.* On a terminal that Claude Code has not detected, `~~text~~` in Claude's responses is printed with its markers instead of being struck through. An SSH connection without `TERM_PROGRAM` forwarded is one such case. If the terminal supports strikethrough, set `CLAUDE_CODE_FORCE_STRIKETHROUGH=1`.

*Synchronized output is not detected.* Synchronized output is the terminal feature identified as DEC private mode 2026. Some emulators, such as Emacs `eat`, implement BSU/ESU but never reply to the capability probe. `CLAUDE_CODE_FORCE_SYNC_OUTPUT=1` force-enables the mode there. It has no effect under tmux. It also leaves the renderer unchanged, which separates it from `CLAUDE_CODE_NO_FLICKER`, the variable that switches to fullscreen rendering.

*A mod's `Image` element appears as dimmed `alt` text.* When the terminal draws kitty graphics protocol images with Unicode placeholders and the `alt` text still shows, `CLAUDE_CODE_FORCE_TERMINAL_IMAGES=1` makes Claude Code draw `Image` elements as pictures. The variable is not meant for every terminal, so confirm that condition first.

*Grayed-out text appears in the prompt input.* This is not a rendering fault. The gray text is a prompt suggestion, a prediction that Claude Code places in the input. `CLAUDE_CODE_ENABLE_PROMPT_SUGGESTION=false` turns suggestions off. The variable takes precedence over the `promptSuggestionEnabled` setting, which is the value that the **Prompt suggestions** toggle in `/config` writes.

On macOS, Linux or WSL, a fix for an SSH session looks like this:

```bash
export CLAUDE_CODE_FORCE_STRIKETHROUGH=1
export CLAUDE_CODE_ENABLE_PROMPT_SUGGESTION=false
claude
```